**Convergence and skill atrophy**

Convergence and skill atrophy are the two pitfalls that Claude Academy's AI Fluency for Creative Work course identifies as the long-term ones in using AI for creative practice. The course sets them apart from the immediate pitfall, which is reaching for AI when you do not know what you want. Recognizing these common pitfalls is one of the goals of its Delegation and Diligence lesson.